**Q: Expansion tracker for the employment-legal plugin: where is it saved, and when?**

The `expansion-kickoff` skill, part of the employment-legal plugin in Anthropic's claude-for-legal repository, has Claude create the tracker on completion, as the last of its steps. Each country gets its own YAML file at this path:

```
~/.claude/plugins/config/claude-for-legal/employment-legal/expansion-[slug].yaml
```

The `[slug]` part is a placeholder that differs for each country's file. The tracker is the persistent record of that international expansion project, and it sits in the same folder as the plugin's `CLAUDE.md` configuration.